Zero data retention (ZDR) eligibility extends to the reasoning Claude performs after a tool returns and before its next call or answer. The eligibility is not unconditional, because Covered Models are subject to restrictions. On Claude Platform, this ZDR-eligible feature goes by the name interleaved thinking, and it is a part of adaptive thinking.